Ingrid operates the gateway server that her company's Claude Desktop users connect through. It has always printed a warning about one policy entry and started anyway. After the latest upgrade it refuses to come up.

The cause is a change in Claude Code 2.1.300. When `claude gateway` meets a `desktop:` policy key that Claude Desktop cannot use from a gateway, it now stops at start. Earlier versions started with a warning in the same situation, which is why Ingrid's configuration ran until now.

The gateway names the offending key when it stops. Ingrid reads that name, finds the key among her `desktop:` policy entries, takes it out, and runs the command again:

```bash
claude gateway
```